**Switching from pre-fetched passages to a search tool**

Moving retrieval from your server's pre-fetch step into a custom tool changes how content reaches the Claude Messages API, but the citation behavior stays the same. In either arrangement `claude-opus-5-6` cites the material it uses without being prompted to. What must carry over is the format: `search_result` blocks with `citations.enabled` set to `true`, which is not the default, on all results alike. Two exceptions apply. JSON-only prompts might yield few or no citations, and in Managed Agents `agent.message` events include none.